Could a model's output survive the level of professional review a lawyer applies before relying on it? At Thomson Reuters, that question is how a new large language model gets evaluated, as Anthropic reported on July 8, 2026. The people asking it are the company's CTO and his team. The CTO had come in four years earlier through Thomson Reuters' acquisition of his startup, and his name is Joel Hron.